Reaching a host that `allowedEgressHosts` doesn't list, modifying a file outside `allowedWorkspaceFolders`, or reading something `blockReadsOutsideWorkingDirectories` keeps from shell commands can still happen in a Claude Desktop Code session whose sandbox is fully running. The sandbox covers shell commands, and several other things execute beyond its boundary. Those exceptions are command-running hooks, MCP servers that run locally over stdio, Claude Code mods, and other processes launched by Claude Code.